**`CLAUDE_CODE_NO_FLICKER` in Claude Code**

`CLAUDE_CODE_NO_FLICKER` is an environment variable that Claude Code added in version 2.1.89. Setting it to `1` opts the user into flicker-free alt-screen rendering with virtualized scrollback. The release presented this rendering mode as an opt-in, enabled by the following value:

```
CLAUDE_CODE_NO_FLICKER=1
```